**Keeping conversations and projects when a company claims its domain**

To keep past conversations and projects from a personal Claude account registered under a work email, a member has to actively choose to bring them into a new organization account. The alternative is starting fresh, and that is also the outcome of doing nothing for 30 days. This decision arises in a domain claim, the step where a Claude Enterprise organization takes in everyone signing in with its email domain. Bringing history along still leaves custom skills and connected apps behind.